**We committed `enableAllProjectMcpServers` to `.claude/settings.json` so that teammates get our MCP servers approved on a fresh clone. It seems to be ignored, even in `claude mcp list`. Isn't that key allowed in project settings?**

The key is allowed there, but folder trust affects whether it counts. Both `enableAllProjectMcpServers` (approve every server in project `.mcp.json` files) and `enabledMcpjsonServers` (approve servers by name) can go in any Claude Code settings file. Until someone accepts a folder's trust dialog, though, Claude Code ignores both keys in the shared project file, `.claude/settings.json`.

In that untrusted state it does honor them from user settings (`~/.claude/settings.json`), managed settings and the `--settings` flag. The rule covers the session itself and also the `claude mcp list` and `claude mcp get` commands, which explains what you saw.